Claude Tag bills the work it does in Slack channels by usage. The charges draw from the organization's usage balance, an amount in the organization's billing currency that an Owner funds. An Owner also sets a spend limit, which caps how much of that balance Claude Tag can use each billing period. The product is offered on Team and Enterprise plans.